Because elicitation offers neither scrolling nor search, it cannot serve a user who must choose from a large or searchable list. This spec-native, zero-UI-code option in MCP also falls short for live-updating progress, for chart, map or diff views, and for previewing something visually before making a choice. In each of these cases the `build-mcp-app` skill, part of Anthropic's `mcp-server-dev` plugin, routes the developer to an MCP app widget.